**Onboarding conversation: a new engineer meets the Claude Opus 4.8 settings**

**Lena:** Our Python settings have three different strings for one model. Is that a mistake?

```python
OPUS_4_8 = {
    "default": "claude-opus-4-8",
    "amazon_bedrock": "anthropic.claude-opus-4-8",
    "bedrock_runtime": "global.anthropic.claude-opus-4-8",
}
```

**Tom:** It is deliberate. A model ID is the string that names the model in a request, and Claude Opus 4.8 has three of them across seven platforms. Amazon Bedrock adds `anthropic.` in front, and Amazon Bedrock (bedrock-runtime) adds `global.anthropic.`.

**Lena:** Which platforms does "default" cover?

**Tom:** The other five. Those are the Claude API, Microsoft Foundry, Claude Platform on AWS, Claude Models on Google Cloud (Google managed) and Claude Models on Google Cloud (Anthropic managed).

**Lena:** I would have put Claude Platform on AWS with Bedrock.

**Tom:** It is a separate platform, and its ID is `claude-opus-4-8` with no prefix.

**Lena:** The cost sheet next to it has five rows. I only knew about input and output.

**Tom:** Those are $5 and $25 per million tokens. The other three come from prompt caching. Writing to the 5-minute cache is $6.25, writing to the 1-hour cache is $10, and reading from the cache is $0.50, all per million tokens. Batch API requests take 50% off input and output.

**Lena:** And the note about `output-300k-2026-03-24`?

**Tom:** That beta header lifts the output limit to 300k tokens on the Message Batches API. Claude Opus 4.8 supports it, along with Opus 4.6, 4.7, 5 and 5.5, Sonnet 4.6, 5 and 5.5, and Haiku 5.5. Before swapping another model into a long batch job, check it against that list.